**Can Claude Platform encrypt our data with a key we control?**

*Q: I'm new to Claude Platform. Is there a way to bring our own encryption key, and which key services work?*

Yes. The feature is called a customer-managed key, abbreviated CMEK. You hold the key in your own key management service, and Anthropic uses that key to encrypt your data. Three services are supported: AWS KMS, Google Cloud KMS, and Azure Key Vault. You create the key in one of them, register it with Anthropic, and attach it in the Claude Console to each workspace that should use it. Your organization needs access to customer-managed keys first, for example through Enterprise Frontier Safeguards (in beta) or Enterprise Data Controls.